**`claude-button-dark`**

`claude-button-dark` is the CSS class that gives the dark version of the Claude button, the sign-in or Linked billing button for Claude Platform OAuth (beta). It is added beside `claude-button` on the element, as in `class="claude-button claude-button-dark"`. The class works by overriding four CSS variables, for fill, hover fill, text and border:

```css
.claude-button-dark {
  --claude-button-fill: #141413;
  --claude-button-fill-hover: #262624;
  --claude-button-text: #FAF9F5;
  --claude-button-border: #73726C;
}
```